**Q: I keep seeing "session resource" in the Claude API's Managed Agents beta. What kinds of things can one actually be?**

There are three kinds: a GitHub repository, a file or a memory store. The beta type `BetaManagedAgentsSessionResource` is a union, meaning that any value of the type is one of several listed types:

```
BetaManagedAgentsSessionResource =
  BetaManagedAgentsGitHubRepositoryResource
  or BetaManagedAgentsFileResource
  or BetaManagedAgentsMemoryStoreResource
```

`BetaManagedAgentsGitHubRepositoryResource` represents a GitHub repository, `BetaManagedAgentsFileResource` represents a file, and `BetaManagedAgentsMemoryStoreResource` represents a memory store. Code that handles a `BetaManagedAgentsSessionResource` therefore has these three cases to cover.